An IT administrator needs a list of only the log files in a folder on a machine running Windows PowerShell 5.1. Claude Code drafts a listing that combines `Get-ChildItem -LiteralPath` with an include filter, and this message appears:

```
Windows PowerShell 5.1 ignores -Include and -Exclude in Get-ChildItem -LiteralPath
```

The message names the trouble exactly: in Windows PowerShell 5.1, the `-Include` and `-Exclude` options are ignored when `Get-ChildItem` is used with `-LiteralPath`, so they would not narrow the listing. When Claude Code shows this, ask Claude to filter with `Where-Object` instead. The administrator writes, "Keep `-LiteralPath`, drop `-Include`, and use `Where-Object` to keep only the log files."